Writing that serves an engineer who builds SDKs but knows little Rust, and also an engineer who knows Rust but has not used the Claude API, is the goal for docs, comments and messages in the Anthropic Rust SDK. Contributors are told to write whole sentences and to use established terms such as "deserialize", "cancel safe", "localhost", "symlink" and "returns", in the way the tokio or reqwest docs do. The guidance is set out in the repository's CLAUDE.md.